A technical recruiter is drafting a proposal to let candidates use AI during programming interviews. Her hiring committee asks whether any well-known company has already done this.

One example comes from the Office Hours with Boris Cherny interview with DoorDash co-founder and CTO Andy Fang. Cherny, the creator of Claude Code at Anthropic, told Fang that DoorDash "famously" started using AI in coding interviews pretty early, adding, "I think, before even we did," with "we" meaning Anthropic. The comparison is Cherny's own recollection, hedged with "I think," so the recruiter should attribute it to him. Cherny raised it as a lead-in to asking how DoorDash finds people who succeed in an experimental environment, and Fang's answer focused on giving people the tools and seeing who picks them up, rather than on interview format.